**Identifying the request field behind a Workspace Policy violation**

To learn which request field a broken Workspace Policy rule applies to, a caller of the Claude platform's Workspaces API checks `field` in the error's details. Its type is `WorkspacePolicyField`, for which `"external_key_id"` is the only documented value. Code should not treat that string as the only possibility, since the API may return other values. The `field` entry sits beside the error code `workspace_policy_violation` in the object named `WorkspacePolicyViolationErrorDetails`.

```
field: WorkspacePolicyField
```